One time only: that is how often a business offering Claude to its own customers goes through organization-level setup for Enterprise Frontier Safeguards (EFS), a beta feature on Claude Platform. The job splits into terms, bucket, and workspaces. All three parts are covered by the EFS platform guide named "Set up your organization", which is intended for companies whose product puts Claude in front of their customers.